**Q: I've done security reviews for years and I'm curious what Uber thinks actually changed with the newest models. Is it mostly about how much context they can work with?**

That matches what Philip Martin, Uber's Chief Information Security Officer, said in an Anthropic interview published October 13, 2026. He called the "really big difference" between prior models and the frontier models of that time their ability to incorporate additional context over long time horizons and, as a result, to generate "really specific outputs." When Uber does a security review or threat modeling for a service, Martin said, the team can let models consume much more context about it. His examples were the code itself, design documents, issues in Jira, and historical context on what the service is supposed to do and what it interacts with.